Spend from Claude Mobile, an incognito chat, a self-hosted runner, Remote Control, or a Cowork scheduled task in the cloud can't be given a cost code per conversation in Claude Enterprise. Chat and session tags don't work there. They're also unavailable where a project's tags take over, namely chats in a project and Claude Code with a project set. Everything outside project tags, such as voice mode, Artifacts, Claude in Chrome, and the Claude API, is outside chat and session tags as well, with one difference: Claude Code on the web does accept chat and session tags.